To set the limit on a budgeted Claude Managed Agents session to five dollars after it has started, send the amount as `"500"`: budget amounts count cents and stay strings, and USD is the only accepted currency. No new format has to be learned, because the dictionary passed at creation works unchanged when updating. A session that was created without a budget cannot gain one this way. The Python method (`anthropic>=0.121.0`, beta) is `client.beta.sessions.update`:

```python
BETAS = ["managed-agents-2026-04-01"]
new_cap = {"type": "limit", "max_list_cost": {"currency": "USD", "amount": "500"}}
client.beta.sessions.update(session.id, budget=new_cap, betas=BETAS)
```